**Q: Seeing pairs of near-identical requests at our proxy from self-hosted Claude Managed Agents: one gets a 422, and a second follows without some fields. Bug?**

That pattern matches intended behavior, provided the missing pieces are the `fallbacks` field and the header `anthropic-beta: server-side-fallback-2026-07-01`. The server adds both to ask for server-side fallback whenever `inference.model_fallback` (`CMA_INFERENCE__MODEL_FALLBACK`) is `true`, which is its default. The setting applies only to the `anthropic` provider.

A proxy that you name in `ANTHROPIC_BASE_URL` might reject the field or the header. If its answer is a `400` or a `422`, the server sends the same call again with both removed, and that retry is your second request. To stop model calls from asking for server-side fallback at all, set `inference.model_fallback` to `false`.